**Q: I keep seeing `server/discover` in MCP traffic logs. What is it for?**

In the Model Context Protocol (MCP) specification version 2026-07-28, `server/discover` is the method a client calls when it wants a server to describe itself. The client sends the request, and the server answers by advertising three kinds of information: which protocol versions it supports, which capabilities it has, and other metadata. The direction is always client to server, so an entry in your logs means a client was asking what the server offers. A typical reply names versions such as `"2026-07-28"`, lists capabilities like `tools` and `resources`, and can carry the server's name and version in `_meta`.